**Q: I opened one of the matter folders that the Commercial Counsel plugin created and found a few Markdown files. What goes in each one?**

In the commercial-legal plugin from Anthropic's claude-for-legal repository, each matter folder, located at `matters/<slug>/`, has three files and may have one subfolder:

- `matter.md` records the client, the counterparty, the matter type, the key facts and any overrides.
- `history.md` is a dated log of events, decisions, drafts and reviews.
- `notes.md` is for free-form working notes.
- `outputs/` is an optional subfolder for skill outputs that belong to the matter.

The slug in the path is the matter's short name, such as `acme-msa-2026`. A folder without `outputs/` still matches the layout, since only that subfolder is optional.